**I assumed every session on a Remote Control server gets its own copy of the repo. Two of mine just made conflicting edits. What happened?**

Isolation isn't the default. When no mode is saved, Claude Code's `claude remote-control` server uses `same-dir`, where sessions share one copy of your files and their edits can conflict. The `--spawn <mode>` flag controls how the server creates sessions, with three values:

- `same-dir`: all sessions work on the shared files.
- `worktree`: each on-demand session gets its own git worktree. This needs a git repository or a `WorktreeCreate` hook.
- `session`: the server serves exactly one session and rejects additional connections. It can be set at startup only.

```bash
claude remote-control --spawn worktree
```

Even in `worktree` mode, the session that the server pre-creates at startup stays in the current directory.